**Four wrong assumptions about Claude API lists and limits**

Developers who learn Claude Managed Agents (beta) first tend to overgeneralize from it. Each belief below is mistaken.

*"Once I hold a cursor, the query is frozen."* A cursor is the opaque value returned in `next_page` and sent back as `page`. It pins down just one parameter: `order`, whose change produces a 400. You may tighten a filter or alter `limit`, the per-page maximum, between requests and carry on with the cursor you have.

*"The whole Claude API pages with `page` and `next_page`."* That scheme covers most Managed Agents lists. Message Batches, Models and several Admin API endpoints work another way. Requests position themselves with `after_id` or `before_id`, and responses report `has_more`, `first_id` and `last_id`. A loop waiting for `next_page` has nothing to follow there.

*"If I see `has_more`, I'm on the `after_id` scheme."* The boolean shows up on both sides. Some `page`-scheme endpoints return it together with `next_page`, so a pager that sniffs for `has_more` to pick its strategy will sometimes pick wrongly. The dependable answer is the endpoint's reference page, which lists its precise pagination fields.

*"Everything my agent integration calls counts against the Managed Agents request limits."* Those per-organization requests-per-minute limits are defined for four resources: Agents, Sessions, Vaults and Environments. Calls to Files and Skills endpoints are subject to the standard tier-based rate limits, so a throttle tuned to the Managed Agents numbers says nothing about how fast you may upload files or manage skills.